Champion teams are the teams a firm chooses to use Claude in its pilot, and Anthropic's Claude adoption roadmap for financial firms recommends picking two or three rather than one. One team yields a single data point. Two or three show whether time savings and quality gains, for example, are repeatable or came from one team's motivation and skill. The roadmap favors teams with a motivated lead who is already experimenting with AI, and says to let them surface use cases rather than prescribing from above.